`prefix_mismatch_behavior` sets what the Claude API does when a thinking block fails the preserved-thinking prefix check. As observed on 2026-12-16 on the Claude API, with a different system prompt or tool set per model and the value `"error"`, a switch from Claude Sonnet 5.5 to Claude Opus 5.5 returns a 400 on the switch. Going from Opus 5.5 to Sonnet 5.5 and back returns a 400 on the return. Both errors are on Sonnet 5.5's block. With `"drop_block"`, only the other model's blocks are dropped.